What does a Claude API call cost when the first model declines partway through its output and a second model takes over? Normal rates apply to the mid-stream decline. The second model's run is charged at that fallback model's own rates, and the API handles cache repricing automatically. These billing rules belong to server-side refusal fallback, the opt-in beta feature that a request turns on with the `fallbacks` parameter, for example in Claude Fable 5.2 (`claude-fable-5-2`) code.